The reorder-policy skill of Anthropic's StockPilot workshop defines two output forms. When Claude acts, it is told to append a JSON line to `/mnt/user/sinks/purchase_orders.jsonl`:

```json
{"sku": "SKU-0057", "supplier_id": "SUP-03", "qty": 700, "expedite": true, "reason": "below reorder point; 2.1d cover"}
```

When Claude only recommends, with no side effect requested, the output is a structured `ReorderDecision`:

```json
{"sku": "...", "reorder": true, "qty": 700, "supplier_id": "SUP-03", "expedite": true, "confidence": 0.85, "notes": "..."}
```

The recommendation form adds `reorder`, `confidence` and `notes`, and has no `reason` field.